Rare gaps appear in the progress log of a CI dashboard built on Claude Managed Agents. After a dropped connection, its Java service reads the session's history and only then subscribes to live updates, so anything emitted between those steps can slip through.

The fix is ordering. With the Anthropic Java SDK's beta sessions API, open the event stream first in a try-with-resources block. The open stream buffers live events while the service pages through history, and it is iterated afterward:

```java
try (var stream = client.beta().sessions().events().streamStreaming(session.id())) {
    for (var past : client.beta().sessions().events().list(session.id()).autoPager()) {
        // record each past event's ID
    }
    for (var event : stream) {
        // skip recorded IDs, handle the rest
    }
}
```

Since the stream starts before the listing, the two can overlap, which is why IDs are recorded. Iterating the stream directly needs Java SDK 3.3.0 or later.